**"Invalid field" on `duration` and `email`**

In the REST API common-errors reference of the partner-built Zoom plugin for Claude, an "Invalid field" error on `duration` is attributed to a duration that is too long. The maximum duration varies by Zoom plan. An "Invalid field" error on `email` is attributed to an invalid email format, and the fix listed is to check the format of the address being sent.